Requests to show modeled performance or to project wealth have a dedicated skill in the BlackRock Advisor Center plugin for Claude. Besides explaining those results, the skill covers methodology and how advisory fees are treated, and it explains performance or projection requests that are not supported. Its name in the plugin's Claude marketplace listing is `wealth-projections`.